**Q: I've had the Go toolchain on my machine for years, so I assume there's no setup on my end for Anthropic's gopls-lsp plugin in Claude Code. Is that right?**

Not quite. The README for gopls-lsp, the Go language server plugin for Claude Code in Anthropic's `claude-plugins-official` repository, has an installation step: you install gopls, the language server itself, using the Go toolchain.

```bash
go install golang.org/x/tools/gopls@latest
```

The README adds one more requirement, which is to make sure that `$GOPATH/bin` (or `$HOME/go/bin`) is in your PATH. Your existing Go toolchain is what you use to run the install command, but the gopls-lsp instructions still ask for both things: gopls installed, and that bin directory included in the PATH.